A billed Code Review can start on a repo because of an approval policy: if the policy uses Claude's review, it runs Code Review on that repo and controls when it runs. This holds in observe mode as well, where Claude Approvals only posts its decision without approving. It is the single dependency among the agents of Anthropic's Claude Ship. Otherwise a team takes on Code Review, PR Steward and Claude Approvals individually, one repo at a time.